**Questions developers ask about stalls, retries and logs in a Claude API eval runner**

*My runner already has an inactivity timer. Why did one worker stay stuck?*
A hung streaming connection can keep sending keepalives indefinitely, and that defeats any timer that waits for silence. Only a hard ceiling on the total wall-clock time of a case, independent of whether the stream looks alive, gets the worker slot back.

*What score does a case get when that ceiling fires?*
It gets none. The attempt is written to `errors.jsonl`, the sidecar file for attempts that never produced a scorable output, and is classed as a timeout. It is never recorded as a zero.

*Should a 429 or 529 be retried, or just logged as a failure?*
It should be retried, with jitter in the backoff and a cap on the number of attempts. Left unretried, these transient errors become false failures that can penalize whichever variant or time of day met more of them.

*Is an immediate retry good enough?*
An immediate retry loop does more harm than no retry. Cost multiplies out of sight, and one 429 can end up tearing down the batch.

*How do I stop retries from distorting my numbers?*
Store the attempt count on each result row. Retries can then be excluded from latency, and the difference between attempts run and attempts scored shows in the data, not only on the bill.

*How much should I save per run?*
Save the full trajectory for each (case, rep), where a rep is one repeated trial: every message, every tool call and result, every error, and the grader's own inputs and outputs. No other habit does more for debugging, because an odd score can be traced to the model or to an eval bug without running anything again.